**Welcome note for an engineer joining a non-promptable Claude product**

You'll be working on our plant-care lookup, which calls the Claude API to match a shopper's description of a houseplant to a care sheet in our catalog. We run it as a non-promptable offering, and that classification shapes most of what you may change.

Start with what earns the status. Claude Platform expects limits that our own product enforces: we must restrict what end customers (the shoppers using our app) can send, what they can see, or both. You'll find a long system prompt in the repository telling Claude to stick to plants. It's useful, and we keep it, but a prompt on its own doesn't make us non-promptable.

On the instruction side, two guardrails apply. The first is that we write every instruction ourselves. The second is that we protect against hidden instructions, meaning directions that reach Claude inside content it reads.

In daily work, the first guardrail rules out three kinds of feature:

- a screen where shoppers edit the system prompt,
- a picker where shoppers choose which tools Claude uses,
- a "custom instructions" box.

Hiding any of these under advanced settings doesn't help, because they aren't allowed even as an option.

The second guardrail affects your integration work. Claude should be connected to just the tools and data that the task calls for. Matching plants requires the care-sheet catalog, so that is what Claude gets. The order history and the store's email tool play no part in the match, so please leave them disconnected, however convenient they look.